**`prompt` and `prompt_file` in the Claude Code Base Action**

`prompt` and `prompt_file` are the two inputs through which the Claude Code Base Action (`anthropics/claude-code-base-action@beta`), a GitHub Action that runs Claude Code inside a workflow, receives its instructions. `prompt` holds the prompt text itself, while `prompt_file` holds a path to a file containing that text. Each input defaults to `''` and is individually optional, but a step must provide one of them and may not provide both.

```yaml
- name: Run Claude Code with direct prompt
  uses: anthropics/claude-code-base-action@beta
  with:
    prompt: "Your prompt here"
    claude_args: '--allowedTools "Bash(git:*),Read,Glob,Grep"'
    anthropic_api_key: ${{ secrets.ANTHROPIC_API_KEY }}
```